**rustls or system TLS: which one does Claude's Rust client pick if I do nothing?**

rustls. A project that runs plain `cargo add anthropic` gets an Anthropic Rust SDK that handles TLS, the encryption of its connections, with rustls. The alternative is opt-in: the `native-tls` Cargo feature puts the system's TLS library in place of rustls.

```bash
cargo add anthropic --features native-tls
```

So the choice is made through the crate's Cargo features. Leave `native-tls` off and you stay on rustls; turn it on and the SDK uses the TLS library of the system. The `anthropic` crate is in beta, which means a minor release before version 1.0 can include breaking changes.